**We've never had a single conflict error from agent updates in Claude Managed Agents, and we don't send `version`. That means nobody's edits are colliding, right?**

The absence of errors tells you nothing here. An update to `POST /v1/agents/{id}` without `version` applies unconditionally and never raises a conflict. When two such updates run concurrently, the most recent one silently replaces the other, and neither caller receives an error. Your edits could be colliding without anyone being told.

To make collisions visible, supply the agent's current `version` with each update. A request whose `version` doesn't match the current one gets a 409, and the caller re-reads the agent and retries. Omitting `version` fits a sync loop that owns the agent, such as a CI script pushing checked-in definitions.